An IT analyst at a factory wants to bring in a system that the plant's tooling does not yet read. While planning it, she is tempted to rename a column in the joined dataset to suit the new feed.

The Claude for Manufacturing plugin treats that layout as fixed. The tabs, columns and required fields of the dataset produced by its data-consolidate skill are set by a contract file, `shared/contracts/consolidated-dataset.md`. That schema is the plugin's stable interface, and `custom-connector` maps new systems onto it. The analyst's new system is therefore fitted to the existing tabs and columns. Because the schema is what new systems are mapped onto, it changes only deliberately and with a version bump, and never incidentally as a side effect of other work.